A Zoom chatbot learns from its webhooks when it has been added to an account and when it has been taken away. Removal of the bot, or deauthorization of the app, produces the Zoom Chatbot API event `app_deauthorized`. Addition of the bot to an account produces `bot_installed`. These descriptions come from the Team Chat webhook events reference in the Zoom plugin for Claude, a partner-built plugin in Anthropic's knowledge-work-plugins repository.